# How to check a practice profile against your seed documents

Seed documents are the existing papers that a team shares during the cold-start interview of the `ai-governance-legal` plugin in Anthropic's claude-for-legal repository. Claude reads them and fills in the AI Governance Practice Profile. These steps follow the template's layout.

1. **Start at the Seed documents table.** It has one row for each of five types: the AI or acceptable use policy, a reference impact assessment, a key vendor AI agreement, the model inventory, and the allowlist or blocklist. Confirm the location, date reviewed and notes in each row.

2. **Compare the policy with "AI policy commitments".** Claude extracts this part from the company's AI policy. It should list prohibited uses, required safeguards, disclosure obligations toward customers, employees or affected parties, approved vendors or tools, and prohibited vendors or tools. The template says that if the policy changes, the user should re-run setup or edit the section.

3. **Compare the prior assessment with "Impact assessment house style".** Check the trigger for an AI impact assessment, the format, the depth, who signs off, and the numbered section-by-section structure taken from the seed assessment. A team that supplied no assessment gets a baseline structure with the note "Baseline structure. Update after completing first assessment."

4. **Review "Vendor AI governance".** The table covers six contract terms: data use, auditability, liability for AI outputs, incident notification, human review rights and model change notification. Its columns hold the company's standard, an acceptable fallback and a "Never" position. Below it, an entry headed "The one thing" names the vendor AI term that is an automatic no.